Plugin assignment lets a Claude Enterprise organization distribute a skill to a single group. A plugin is a bundle of skills and other components such as connectors and sub-agents. When a skill is bundled into a plugin and the plugin is assigned to a specific group, only that group sees it. Distribution can attach to a group this way even though the setting for creating and using skills is organization-wide.